`vouch-resume` picks up a failed or interrupted run in Vouch, a pipeline plugin in the Claude plugin marketplace. It re-runs the phases that are in the failed or skipped state and does not disturb the phases that have completed. The plugin's listing calls it useful after a crash or after topping up the budget.